An infrastructure engineer wants her deployment agent to be more persistent, yet she worries that it will edit a config file her team marked as off limits.

Anthropic's suggested "Finishing work" system prompt text for Claude Fable 5.2, which discourages ending a turn early, draws this line. Errors and timeouts are ordinary obstacles to work through. Deliberate blockers get different handling:

```text
If someone clearly decided something is a hard blocker, such as a file marked not to be touched, access that was intentionally withheld, or a safety guardrail, leave it alone, say plainly what you found, and look for another safe way to finish the task.
```

Under that text, stopping before completion is very rarely merited: the task can't advance without user input, or the blocker is deliberate and shouldn't be worked past. The text also states that it doesn't override confirmation on risky or destructive actions.